**Q: I figured I'd have to design a report format from scratch for the SRE agent in agent-sdk-workshop. Is there one already?**

There is. The starter system prompt of the SRE agent breakout in Anthropic's `agent-sdk-workshop` already contains a structured output template with four parts: IMPACT, TIMELINE, HYPOTHESIS and NEXT STEPS. The template gives the agent's report on the mock checkout incident a fixed shape for the human on-call to read.

One of the workshop's suggested experiments goes in the opposite direction from designing a format. Remove the template from the prompt, run the investigation again, and see whether the output gets muddier without those four parts.